IAM roles, granted on the Google Cloud project, provide access to Claude Models on Google Cloud (Anthropic managed) in place of API keys. This matters when you arrive from an existing Anthropic organization, because its API keys don't carry over. Neither do its workspaces or Claude Console settings, so workspaces have to be recreated in the new organization. Stored resources remain in the existing organization, namely files, skills, batches, and Claude Managed Agents resources.